Every token in a workspace can be revoked by a single action in Claude Platform Linked billing (beta): archiving that workspace. This matters for per-customer OAuth access tokens, the credentials that each bill one linked customer, because the Claude requests sent with them all execute in one place. That place is the workspace you set as your app's default.